sysVI (System Variational Inference) splits the variation in a dataset into two kinds, as described in the scvi-tools skill of Anthropic's bio-research plugin. Biological variation covers cell type, state and trajectory. System variation covers technology, study and lab effects. The skill gives this two-part breakdown in its reference file `batch_correction_sysvi.md`, under the heading "Understanding sysVI Architecture".